Inference cost fell by 10 to 100 times once 10,000 synthetic residents were batched into about 300 representative personas, and accuracy against historical results and the prediction markets Kalshi and Polymarket stayed the same. Tejas Prabhune credited the grouping to an evolutionary clustering algorithm that Claude created and ran itself, replacing a costly first design with one inference call per resident. The change happened in Sim Francisco, a Claude Opus 4.8 Build Day hackathon project, whose team told other builders not to accept the first working approach, particularly an expensive one.